**Q: My branch already contains the change. When the single-agent-loop skill reruns both sides after an unclear result, how does the "before" side get scored fairly?**

It runs on the old code. The single-agent-loop skill in Anthropic's single-agent-loop-kit repository requires this for a rerun, in which extra reps run on both the last kept variant and the new one. Claude checks out the commit that the last kept variant was scored on in a second working copy, using `git worktree add`. It runs the eval there and points the output at the same results folder. The commit that each rerun used is recorded, and the second working copy is removed afterwards.